**Q: Quick rule for deciding whether a note is worth writing down for Claude Code?**

Ask two questions about the note before you write it:

1. Could Claude find this by reading the code?
2. Would Claude actually go and look?

When both answers are yes, leave the note out. Your test framework is a typical case, because Claude reads the code at the start of every Claude Code task and picks it up there.

A decision made in a team meeting fails the first question, since it never reached the repo, so that one is worth recording. The second question matters because a fact can sit somewhere in the repository without Claude going to look for it, and such a note doesn't qualify for being dropped.